Marisol manages a few rental flats and wants her inbox to spot unhappy tenants and pull the flat number out of repair requests. She wonders whether this needs a model call or just a few string checks.

In Anthropic's email-agent demo, listeners are TypeScript files that act on email events, and `context.callAgent()` is the method that sends a prompt and a schema to an AI model. The demo's listener-creator skill says to use `context.callAgent()` when a listener is:

- detecting urgency, importance or sentiment
- classifying email content or intent
- extracting structured data from email bodies
- making nuanced decisions based on context
- running any logic that involves "understanding" the email content

Both of Marisol's needs are on the list. A tenant's frustration is sentiment, and the flat number is structured data taken from the body, so both call for AI.